The application reached from a vendor's link looks past the vendor's product to the company's other uses of Claude. When requesting zero data retention or Enterprise Frontier Safeguards (EFS, beta) in Anthropic's Verification Portal, the company lists IDs of its other Claude organizations, AWS accounts, Azure subscriptions and Google Cloud projects that use Claude, giving project numbers for Google Cloud. It also states whether people outside the company use a product that it built on Claude and whether they can prompt the model, with a product link and short description.